**When the commercial-legal plugin writes up a matter, how does it classify the work, and how long is the background description supposed to be?**

The `matter.md` template in the commercial-legal plugin's matter-workspace skill (anthropics/claude-for-legal) handles these in two sections. Under "Matter type", the matter is labelled as one of seven options: vendor MSA, customer agreement, NDA, SaaS subscription, amendment, renewal or other. A one-line rationale accompanies the choice.

"Key facts" is the background description, and it runs 2–5 sentences. Those sentences say what the matter is about, who the stakeholders are, what is at stake, and what makes the matter different from the default playbook, meaning the practice's standard contract positions.